**Organization domain settings plus per-tool lists**

Organization-level domain settings, kept on the Capabilities page of the Claude Console, apply together with the per-tool lists (`allowed_domains` or `blocked_domains`) of an agent in Claude Managed Agents (beta header `managed-agents-2026-04-01`). Neither side overrides the other. For `web_search`, the agent receives only the results that the organization's restrictions and its own lists both allow. For `web_fetch`, a URL has to pass all the lists, and a call for a URL excluded by any one of them returns an error result.